**A network error during a server restart does not lose the research**

When the browser shows a network error because the development server went down mid-turn, the work survives. Only the held-open response belonged to the local process; the Managed Agents session finishes the turn on its own, and selecting the chat in the sidebar afterwards shows the replies. Finished conversations are not affected at all, and the sidebar and every transcript reappear. The Chat SDK × Claude Managed Agents quickstart behaves this way across a restart of `npm run dev` because its state is the sessions API.